Frontmatter hooks in a Claude Code project skill, meaning hooks written in the skill's YAML frontmatter, follow the same workspace trust rule as hooks in settings files. The consequence is that they can run under `-p` in a folder you haven't trusted. Project subagents are handled differently: their frontmatter hooks wait until you accept the workspace trust dialog for the folder.